**Remote Control and your other devices**

Remote Control is what makes a local or SSH session in the Claude Desktop Code tab show up on your other devices. Once Remote Control connects a session, it appears in the session list at claude.ai/code and in the Claude apps on devices signed in to your claude.ai account. A session connects either when you turn Remote Control on for it or when it connects automatically as it starts.